For a government, legal aid or clinic practice, the `cold-start-interview` skill of the privacy-legal plugin (in Anthropic's claude-for-legal repository) directs Claude toward a supervision model. The interview then covers the supervising attorney, the review mechanics for DPIAs (data protection impact assessments) and DSAR (data subject access request) responses, the sign-off chain before external communication, and any restrictions on the user's practice.